**After I added Anthropic's sample Python validator to my bash tool handler, commands like `cat > fetch_joke.py << 'EOF'` get refused. Did I wire it up wrong?**

Your wiring is probably fine, since that refusal is expected. The sample `validate_command` function for Claude's bash tool splits a command into tokens and rejects any operator written as a separate word, drawn from this set:

```python
SHELL_OPERATORS = {"&&", "||", "|", ";", "&", ">", "<", ">>"}
```

That rules out spaced chaining with `&&`, pipes and redirection, all of which appear in other bash tool examples from Anthropic. Your command trips on the standalone `>`. Each application has to decide for itself which commands and operators it allows, so adjust the check to your needs. Whatever you choose, the check only catches obvious mistakes, and the real control is running the session in a container or virtual machine.